**Nine tools with the `econ_index_` prefix**

Nine tools for querying public data on Claude usage have names that start with `econ_index_`. Three are list tools: `econ_index_list_countries`, `econ_index_list_subregions` and `econ_index_list_top_work_tasks`. Five are get tools: `econ_index_get_dataset_overview`, `econ_index_get_global_usage`, `econ_index_get_usage_by_country`, `econ_index_get_usage_by_subregion` and `econ_index_get_occupation_usage`. The remaining one is `econ_index_compare_regions`. Together they form the full tool set of the read-only Anthropic Economic Index plugin for Claude.